XML-style tags such as `<report>`, `<policy>` and `<documents>` enclose the material in Anthropic's example prompts for reducing Claude's hallucinations (incorrect or context-inconsistent text). A template variable like `{{REPORT}}` stands inside the tags, and the safeguard instruction comes after them:

```text
As our M&A advisor, analyze this report on the potential acquisition of AcmeCo by ExampleCorp.

<report>
{{REPORT}}
</report>

Focus on financial projections, integration risks, and regulatory hurdles. If you're unsure about any aspect or if the report lacks necessary information, say "I don't have enough information to confidently assess this."
```

Instructions about quote extraction and claim checking take the same position, below the tagged content, in the other examples.